**Q: Drag and drop, or press and release separately: which computer toolset actions handle that in the Claude beta Messages API?**

Three actions are relevant. `left_click_drag` (input type `BetaComputerLeftClickDragInput`) clicks and drags the cursor from `start_coordinate` to `coordinate`, so a single call carries both ends of the drag.

The other two split the button press into halves. `left_mouse_down` (`BetaComputerLeftMouseDownInput`) presses and holds the left mouse button at the current cursor position. `left_mouse_up` (`BetaComputerLeftMouseUpInput`) releases the left mouse button. All three are members of the `BetaComputerToolUseBlock` union, and each has `toolset_name` set to `"computer"` and `name` set to the action.